Dynamic routing or guaranteed data routing is a choice available for Claude Sonnet 4.5 and later on Amazon Bedrock, through global and regional endpoints respectively. Bedrock also decides its own lifecycle dates and has its own identifiers, taken from the bedrock-mantle endpoint or, for models offered only on bedrock-runtime, from the inference profile. Claude Opus 5.6 is `global.anthropic.claude-opus-5-6`, Claude Sonnet 5.6 is `global.anthropic.claude-sonnet-5-6` and Claude Fable 5.2 is `global.anthropic.claude-fable-5-2`. Claude Haiku 5.5 has no `global.` prefix: `anthropic.claude-haiku-5-5`.